**The `anthropic.environment.work` span: source and kind**

`anthropic.environment.work` is an OpenTelemetry span that records the handling of a work item in a self-hosted sandbox. Its span kind is `INTERNAL`. Two sources emit it: Anthropic's CLI, `ant`, and the Anthropic SDK in three languages, which are Python, TypeScript, and Go. The Claude API is not among its sources, so the span originates on the side that runs the CLI or the SDK.